# Design note: Claude Fable 5.2 as an asynchronous orchestrator

**Role.** Claude Fable 5.2 plans a long job and hands parallel pieces to subagents, which are model sessions it starts through a tool. Early testers did well with it planning and orchestrating other models, and delegating can shorten work that runs well in parallel.

**Communication.** No one watches the job live. That suits Claude Fable 5.2, which handles long-running asynchronous tasks well and is recommended by Anthropic for work that needs no frequent updates. We accept several tool calls between messages, since such runs persist even when a harness reminder and prompt text for an opening line and recap are both active. We omit that prompt text: it is meant for cases with a human directly in the loop, and it raised output tokens per task by roughly 20 percent on coding tasks. An interactive mode would enable it alongside the reminder, because with it Claude Fable 5.2 spoke before its first tool call in every run.

**Cost.** Subagents can be a large portion of the bill, so we verify their default model. If Claude Fable 5.2 over-delegates, the tool description will state a subagent's added cost, when delegation is and isn't justified, and how to brief one. A longer description centered on cost roughly halved the subagent count against a shorter one in Anthropic's tests at `high` effort.

**Context hygiene.** Caution inherited through memory, notes, and instruction files can make Claude Fable 5.2 ask for needless approvals, which Anthropic saw mainly with several agents working together. We prune outdated entries such as "never retry".